**Running code or granting permissions for an MCP-served skill**

Nothing in a skill delivered by an MCP server is trusted by default. Before a host executes code on its own side for that skill, the user has to approve it explicitly, and approval given for one skill does not carry to another. The same per-skill approval applies when a skill asks for permissions. In the MCP Skills extension, the named example of such a permission grant is `allowed-tools`.